**How an agency user signs Claude Code in to Claude for Government**

Signing in takes both a browser and a terminal. The default browser loads the Claude for Government sign-in page, where the user authenticates through the agency's identity provider and approves only after comparing the code on the page with a one-time code printed in the terminal. That step follows a check of the gateway's certificate. To get there on a device with managed settings deployed, a newcomer types `claude`, while a returning Claude Code user enters `/login` at the prompt. Either leads to pressing **Enter** on the **Cloud gateway** screen. Claude Code is in early access here.